An engineering manager is taking over a colleague's Claude project and has two questions before the handover: what material has been added to it, and who can reach it.

Anthropic's Compliance API answers them with two sub-paths of the project:

```
GET /v1/compliance/apps/projects/{project_id}/attachments
GET /v1/compliance/apps/projects/{project_id}/collaborators
```

The `/attachments` endpoint lists the files and documents attached to the project. The `/collaborators` endpoint lists the users, groups, and organization-wide grants on the project. That second list covers more than named individuals, so the manager should read all three kinds of entry: a group or an organization-wide grant appears there alongside single users. Both calls take the same `{project_id}`, and together they give her the contents and the access picture for the handover.